# Case study: cleaning up a workshop's Managed Agents setup

After a two-day internal workshop, an organizer runs `terraform destroy` on the Claude Managed Agents resources that the Anthropic Terraform provider had created on the Claude API. The configuration holds one agent, two scheduled deployments, an environment, a vault with a credential, and a memory store with several memories.

**The role comes first.** The organizer's login has the user role, which can read the agent, deployments, environment, vault and credential but not destroy them. Creating, changing or destroying those five types takes at least a developer role, held in the organization or in the workspace where the login acts. Workspace Limited Developer in the workshop workspace satisfies this, so an admin grants it.

**One deployment is worth keeping.** A participant's weekly summary has found real users. Destroying `anthropic_beta_agent` archives the agent permanently and takes its deployments along, so the summary is moved to a new agent outside the teardown beforehand. The other `anthropic_beta_deployment` is archived for good, and its schedule ends.

**The rest is deleted, not archived.**

- `anthropic_beta_environment`: the environment is deleted.
- `anthropic_beta_vault` and `anthropic_beta_vault_credential`: both are deleted.
- `anthropic_beta_memory`: each document is deleted.
- `anthropic_beta_memory_store`: the store is deleted, because it isn't archived. Destroy doesn't delete a store that is archived.

**A possible stop.** Some of the provider's resources have deletion protection, which is on by default. Where it's on, `terraform destroy` returns an error in place of these outcomes, so the organizer checks each type's reference page on the Terraform Registry before the run.